**Q: My understanding is that the ICD-10 skill's final answer keeps the dots in the codes, and any reformatting is left to a later system. Do I have that right?**

Yes. The answer format of the icd10-cm-skill, in Anthropic's anthropics/healthcare repository, says codes appear exactly as the ICD-10 Codes connector returned them, dots included. Any reformatting for a specific claims system happens downstream, not in the skill's answer. The reply ends with the codes on their own labeled lines, so that the first-listed diagnosis (the reason for the visit) is unambiguous. The skill's example looks like this:

```
First-listed: E11.65
Secondary: I10, Z79.4
```

The "First-listed:" line carries the first-listed diagnosis, and the "Secondary:" line carries the other codes on the claim.